Guessing a role's source identity from the end of its name succeeds for only three of the ingest, read, maintenance, media-erasure and verify roles on an Enterprise Frontier Safeguards (EFS) customer-held Amazon S3 bucket. The guess is right for `anthropic-efs-ingest`, `anthropic-efs-read` and `anthropic-efs-verify`. It fails for maintenance, whose trust policy lists several purposes:

```yaml
sts:SourceIdentity: [anthropic-efs-maint-manifest, anthropic-efs-maint-rewrite, anthropic-efs-maint-reclaim, anthropic-efs-maint-backstop]
```

It fails again for the role whose name ends in `-media-erasure`, because Anthropic's CloudFormation template ties that role to `anthropic-efs-purge`.